`bedrock-runtime` and `bedrock-mantle` are two Amazon Bedrock endpoints, and they identify Claude models from before the 4.6 generation in different ways. On `bedrock-runtime` the ID includes the snapshot date, for example `anthropic.claude-haiku-4-5-20251001-v1:0` for Claude Haiku 4.5, with an inference profile prefix added for calls. On `bedrock-mantle` these models are listed by an ID without the date. Claude Platform on AWS and Microsoft Foundry also leave the date out, and each platform's model table has the ID to use.